To hide tool activity in a Claude Code chat in VS Code, press `Ctrl+Alt+F`, run the "Claude Code: Toggle Focus view" command, or use the chat-menu toggle. The activity then sits behind a per-turn summary that can be expanded, while a live running-tool indicator remains. This display, introduced in version 2.1.221, is called Focus view.